`stop_reason` `"compaction"` on a Claude message thread means input tokens reached the trigger of threshold compaction (beta `compact-2026-01-12`), so the API ran its summary step and stopped. The response includes a `compaction` block, whose `content` is `null` if no summary exists, and it might include others such as server tool blocks. Neither the response nor the request's messages are stored, so a continue request from that response's `id` returns a 404 error.